# Plan review: preparing Cowork (local mode) for the HIPAA configuration

An IT administrator at a Claude Enterprise organization drafted a plan for moving from the earlier (local mode) HIPAA configuration to the unified one. Cowork (local mode) means local Cowork sessions in Claude Desktop. The reviewer's comments follow each line.

> "IT applies the configuration, then prepares the computers."

Both the role and the order need changing. The Primary Owner applies the HIPAA configuration. The IT or security administrator prepares the macOS and Windows computers where members run Cowork, and Anthropic recommends completing that work beforehand.

> "IT handles every task without outside help."

Three tasks need an Owner of the Claude organization, so request them early. An Owner is needed for the organization ID used in the Claude Desktop policy, for the Cowork network setting that limits network access for shell commands, and for checking that Cowork is on after the configuration is applied.

> "The move wipes local tasks."

Moving from the earlier (local mode) configuration doesn't delete local work. The cleanup of inactive Cowork tasks that already runs on members' computers does continue.

> "The VS Code and JetBrains extensions still run, so they are covered."

The Claude Code extensions for those editors keep working, but they aren't part of (local mode) and the Business Associate Agreement (BAA) with Anthropic doesn't cover them. Check the Eligible Services list in Anthropic's HIPAA-ready offering Implementation Guide.

> "Include the Claude Desktop deployment on a third-party platform."

Remove this line, because the HIPAA configuration doesn't apply to Claude Desktop on third-party platforms.